# Decision guide: which Claude Cowork approval mode to pick

An approval mode in Claude Cowork sets when Claude stops to ask you before acting. On accounts that show **Chat** and **Cowork** as separate options, there are three modes, and each has a full name in the menu and a short label on the picker.

| What you want | Mode | Picker label |
| - | - | - |
| A question before Claude uses a new tool or opens a new site | **Manually approve** | **Manual** |
| Claude working on its own, pausing when something looks unsafe | **Automatically approve** | **Auto** |
| No pauses at all, even for unsafe actions | **Skip all approvals** | **Skip** |

**Choose Manual** when you want to be asked before each new tool is used or each new site is opened.

**Choose Auto** when you want the work to proceed without you, while keeping a check on anything that looks unsafe.

**Treat Skip with caution.** It can put your data at risk, because Claude continues even through unsafe actions.

Connectors affect the choice too. Both Auto and Skip extend to your connectors, so set tool permissions to decide what Claude can use in each one. A tool marked **Needs approval** does not prompt you under Skip; it runs without asking.

Your options may be narrower than three. A mode that doesn't work with the selected model is grayed out, and on Team and Enterprise plans an admin decides which modes members get.